On reads, `organization_id` names the organization whose data the Claude Enterprise Plugins API should return. Any `GET` endpoint takes it as a query parameter, for example `GET /v1/organizations/plugins?organization_id={organization_id}`. Writes do not accept it. Leaving it out makes the key read the organization it was created in. The exception is a key with no organization of its own, which has to supply the parameter every time.